When to step in, along with hedging and pricing, is left to the human team in Anthropic's picture of a financial firm that uses Claude for routine work. The routine items passed to Claude there are fill forensics, the parsing of dealer runs and pre-market prep. This allocation applies to the trading and execution seat, part of the front office in Anthropic's guide "The AI investment firm".